`something already exists at the memory store's path` is a log message from a self-hosted Claude Managed Agents (beta) worker, and it has two possible causes. Another session on the same filesystem may be using that path, or an earlier session's worker was killed before teardown and left the directory behind. Check whether a worker still runs a session on that path. If so, don't remove the directory; that worker removes it when finished. Otherwise delete the directory named in the log line, which loses its unsynced edits.